Claude for Excel, the Excel add-in for Pro, Max, Team, and Enterprise plans, updates cell values while keeping formula relationships intact. Because the formulas survive the edit, downstream cells (the cells that depend on the changed value) recompute correctly. A typical request is "Change the discount rate to 8% and update dependent calculations." Another is "Flex the growth rate from 5% to 10% and show me the impact on terminal value." Changes should always be reviewed before the work is finalized.